**Q: What exactly lands in the history as the assistant turn in the `ConversationManager` chat pattern for the Anthropic Python SDK? The whole response?**

Only the first text block. A Claude response's `content` is a list of typed blocks, and the pattern picks one:

```python
assistant_message = next(
    (b.text for b in response.content if b.type == "text"), ""
)
self.messages.append({"role": "assistant", "content": assistant_message})
```

Blocks of other types, such as `thinking`, are skipped, and so are later text blocks. If the response has no text block, the stored value is an empty string. Text-only storage doesn't fit compaction, the beta feature on Fable / Mythos 5/5.1/5.2, Opus 4.6+ and Sonnet 4.6+ that summarizes earlier context server-side. There you append `response.content` so that the `compaction` block is passed back.